Customer content on Claude Platform on AWS, such as prompts and outputs, is processed and stored by Anthropic on AWS infrastructure. One exception depends on a workspace's age: for workspaces created before September 18, 2026, 00:00 UTC, Anthropic might process and store that content outside AWS. Anthropic's data use policies describe how content and metadata are processed and stored.